**Append-only conversations and their cache breakpoints**

Prompt caching in the Claude Messages API depends on breakpoints, the `cache_control` markers a developer places in a request. Message threads (beta, header `message-threads-2026-08-12`) leave that arrangement intact: storing a conversation in a thread doesn't cache it. What changes is that a thread only grows, and a continue request can't send an earlier message a second time.

The first consequence is permanence. Once sent, a breakpoint can be neither relocated nor withdrawn. Breakpoints from the create request go on working in every later turn when they sit on `tools`, on `system`, or on a message block ahead of the final one.

The second consequence concerns new turns. A breakpoint on the final block of `messages` writes the cache on the request that carries it, so caching each turn takes a breakpoint on every request. A request that has none might still get a partial cache read. The top-level field handles this without per-block work:

```python
reply = client.beta.messages.create(
    model="claude-opus-5-6",
    max_tokens=1024,
    cache_control={"type": "ephemeral"},
    messages=[{"role": "user", "content": "Where is my order?"}],
    thread={"type": "continue", "previous_message_id": first.id},
    betas=["message-threads-2026-08-12"],
)
```

The API applies it to the last block in `messages` that can be cached, so the turn reads prior conversation from the cache and adds itself. As a fixed field, it must have the same value here as on the create request that returned `first`.

Placement can be redone only in a new create request. When replaying a conversation with hand-placed message breakpoints, clear the earlier ones and leave one on the last block to remain within the limit of 4.